**Choosing whether memory notes are copied into Claude Enterprise**

An organization that turned memory off in Claude Desktop on a cloud provider, called Claude (third-party), decides what happens to the notes at migration. Copying them means deleting the entry that disabled memory and having users restart Claude (third-party) ahead of the configuration change. Skipping them works only on Claude Desktop 20.24353.0 or later, in either of two ways. One is `autoMemoryEnabled` set to `false` in the computer's Claude Code managed settings. The other is leaving that entry in the policy or profile, copied there if a bootstrap server sends it: `mcp__memory` in `disabledBuiltinTools`.